Last month an advisor signed in to link her portfolio platform to Claude, but in today's chat about a widower's estate plan its data is unavailable. She needs to know whether the link broke or something simpler happened. The estate-and-tax-brief skill in Anthropic's Claude for Financial Advisors plugin explains how Claude should interpret `ListConnectors`, the tool that lists connectors, when it returns entries. Claude is to read the `enabledInChat` field, not `connected`. An entry with `connected: true` and `enabledInChat: false` is authenticated but switched off for this chat, so Claude is told to let the advisor know she can enable it there rather than reporting the platform as unconnected. When `connected` is missing or `null`, the status is unknown, and the skill says this does not mean disconnected.